`claude-haiku-4-5@20251001` is how GCP Vertex AI spells the `memory_model` of Claude Commerce Agents, because Vertex marks a dated snapshot with `@`. On Microsoft Foundry the same field defaults to `claude-haiku-4-5`: Foundry expects a deployment name from your resource, and the default names follow the dateless first-party ids. The shopping and merchant ids, `claude-sonnet-5-5` and `claude-opus-5-5`, need no change on either platform. First-party ids are what Managed Agents accepts. These rules come from the commerce-agents deployment guide.